**Q: Is there a worked example of how a company might split connectors across groups in Claude Enterprise?**

Claude Academy's example company, Pluto, shows one. Pluto added its drive and its wiki for every group at read-only depth, so Claude can see those systems without changing them. It added the ticket tracker as read-write for Engineering, whose workflow files tickets all day, and the risk owner signed off on that write grant. The payments-eng group, which Pluto keeps separate from Engineering, stays read-only. Any connector whose data falls outside that group's remit is left off it entirely, in line with the tighter posture Pluto's Payments & Trust area takes throughout the rollout.